Python developers who want one agent to fan work out to many background agents, without first building delegates or choosing an advisor model, need a single creation call in Claude Managed Agents (beta). The feature is dynamic workflows, and the call is `client.beta.agents.create` with a `multiagent` value of type `multiagent_20261001`. SDK types for it require Python SDK 1.13.0 or later, and the SDK sends the `managed-agents-2026-04-01` beta header automatically. On Amazon Bedrock only the older `coordinator` type exists, which cannot start workflow runs.

```python
agent = client.beta.agents.create(
    name="Contract Reviewer",
    model="claude-opus-5-6",
    system=...,  # says when to start a workflow run
    tools=[{"type": "agent_toolset_20260401",
            "default_config": {"permission_policy": {"type": "auto"}},
            "configs": [{"name": n, "enabled": False} for n in ("web_fetch", "web_search")]}],
    multiagent={"type": "multiagent_20261001", "workflows": {"type": "enabled"}},
)
```